**Am I right that the Zoom plugin's sample webhook server routes only a handful of event types and just logs the rest?**

Yes, it routes five. The `handleEvent` function in the Zoom plugin's webhook server example, in Anthropic's knowledge-work-plugins repository, is a switch statement on the Zoom event name. Its cases are `meeting.created`, `meeting.started`, `meeting.ended`, `meeting.participant_joined` and `recording.completed`, and each one passes the payload to its own handler function. Any other event reaches the default branch and is logged as unhandled. This excerpt shows one case and the default:

```javascript
switch (event) {
  case 'meeting.started':
    handleMeetingStarted(payload);
    break;

  default:
    console.log(`Unhandled event: ${event}`);
}
```